A cost report for Claude API traffic that uses prompt caching needs a separate column for each price tier. Tokens written to the cache cost about 1.25x and come from `cache_creation_input_tokens`. Tokens served from the cache are cheaper, by an amount that depends on the model, and come from `cache_read_input_tokens`. Uncached tokens are full price and come from `input_tokens`. The Anthropic Python SDK places all three on `response.usage`.

```python
written = response.usage.cache_creation_input_tokens
served = response.usage.cache_read_input_tokens
uncached = response.usage.input_tokens
```